**Is `action_urls` supported on Microsoft Foundry?**

*Our inference runs through a Foundry deployment hosted on Anthropic, so I expected to request Verification Portal links there too.*

`POST /v1/user_profiles/{id}/action_urls` is not available on Microsoft Foundry. With a Microsoft Foundry deployment hosted on Anthropic, you create the enrollment link from the Claude API organization that created the user profile.

Find out which Claude API organization made the profile and issue the request from there, with the profile's ID in the path and `action.type` set to `enroll_end_user`. The end customer then opens the returned link to connect the profile to their own Anthropic organization.